Access requests at a regional bus company take a week, so the developer of its lost-property assistant wants to file one complete request before connecting the company's Azure key to Claude. The developer also hopes to see afterward when Anthropic used the key.

Setting up a customer-managed encryption key (CMEK) with Azure Key Vault calls for these on the Azure side:

- **On the vault:** permission to create keys and to assign RBAC roles.
- **In the Entra tenant:** permission to create service principals, through Application Administrator, Cloud Application Administrator, or an equivalent custom role.
- **For logging:** a diagnostic setting on the vault for the `AuditEvent` log category.

The last item is what makes the key's use visible. With no `AuditEvent` diagnostic setting, Anthropic's key operations leave no audit trail, so it belongs in the same request as the permissions.